**I'm using structured outputs with Claude from Rust, and I already have structs describing the data I want back. Writing the same shape out again as a JSON schema by hand feels silly. Am I stuck doing that?**

You aren't. The Anthropic Rust SDK (the `anthropic` crate, currently in beta) has a Cargo feature named `schemars` for this situation. It adds JSON schemas derived from your Rust types, meant for use with structured outputs. A JSON schema is the description of the shape the data should have, and with this feature that description comes from the types you have already defined.

Cargo features are optional parts of a crate, so switch this one on by name:

```bash
cargo add anthropic --features schemars
```